# Decision guide: which control changes Claude Code's Code Review?

Code Review in Claude Code reviews pull requests, and three separate controls shape its behavior. Match the change you want to the control that owns it.

| What you want | Where to make the change |
|---|---|
| Claude Code should know something about the project in every task, reviews included | `CLAUDE.md` (Code Review reads `AGENTS.md` files as well) |
| Reviews should flag something, rate it at a certain severity, or skip it | `REVIEW.md` |
| Reviews should be more or less thorough | Ask an Owner to change the review level |
| Reviews should run at different times | Ask an Owner to change the **Review runs** setting |

The first two rows are instructions that you commit to the repository. Through committed files a team can cut the volume of nits (minor comments), stop comments on generated files, or add a rule that matters to it. The last two rows are settings, and the person to ask is an Owner.

When an instruction could go in either file, ask whether it changes review behavior. "Report at most five Nits per review" does, so it goes in `REVIEW.md`. A description of how the project is organized is general context, so leave it in `CLAUDE.md` and keep `REVIEW.md` free of it.

If you also want the local `/code-review` command to follow the same review rules, the root `REVIEW.md` covers that case, provided you are running Claude Code v2.1.333 or later.